Whether users of Claude Desktop on 3P (third-party mode) may create or upload skills, and whether Claude may save them, is decided by one boolean setting. It leaves several things alone: skills that are already on the device, skill files placed there from outside the app, the organization's plugins, and bundled skills, which have their own switch in `disableBundledSkills`. The setting appears in the app as "Allow user-created skills," and its key, supported since version 1.25927.0, is `skillCreationEnabled`.